Claude Managed Agents has multilingual support always on. Multilingual support means that Claude can take input and produce output in languages beyond English, and a developer using Managed Agents has nothing to enable for it. This holds for all models on the three platforms that list Managed Agents for the capability: the Claude API, Claude Platform on AWS, and Claude Models on Google Cloud (Anthropic managed).